**`serve` in `rmcp` and its limit**

`serve`, in the `rmcp` Rust SDK for the Model Context Protocol (MCP), performs only the legacy handshake when used alone. Under that handshake a server cannot offer features of the 2026-07-28 revision, such as an `outputSchema` (a tool's schema for structured results) whose root is an array. For this reason the tutorial client on `rmcp` 3.4 connects through a different method and imports the types it needs:

```rust
use rmcp::service::{ClientLifecycleMode, ClientServiceExt, RoleClient, RunningService};
```

It calls `serve_with_lifecycle` with `ClientLifecycleMode::Auto`.